A security team that wants to trace what Claude did inside a connected tool can read that tool's existing audit log. The actions appear there like any user's, attributed to the service account the organization itself created for Claude Tag, the Slack-based Claude teammate. When an entry came from a request that ran on a member's personal connectors, the log names that member, so searching only for the service account will miss it.